A developer at a landscaping firm has a one-sentence idea: an agent that turns site-visit notes into a quote spreadsheet. She has never configured a hosted agent, and she would prefer being walked through it over filling in settings she doesn't recognize.

This command starts an onboarding interview for Claude Managed Agents, the service in which Anthropic runs the agent loop and sandbox:

```
/claude-api managed-agents-onboard
```

The interview opens with a single prompt asking what the agent should do and what kicks it off: a person, an event or a schedule. From her answer it drafts an agent config (tools, skills, model, system prompt) as a proposal she can react to, with at most one batched follow-up for real gaps. It then covers the environment, meaning the sandbox, and ends at a live test session.